Seven items make up a French company's full profile as one Claude plugin returns it: directors, active or struck-off status, APE/NAF activity code, registered office, share capital, legal form and legal name. A user reaches the company by searching on either its SIREN number or its name. The plugin that does this, using data from the Registre National des Entreprises (RNE), is Contract-Factory — Sociétés & SIREN on the Claude marketplace.